**Q: Semgrep's AI tells people some security alerts can be ignored. How many, and do the humans actually agree with it?**

Anthropic's case study on Semgrep reports that, with Claude, Semgrep confidently labels 20% of security findings as safe to ignore. Two agreement figures accompany that number: users agreed with the labels at a rate of 92%, and security researchers agreed at a rate of 96%. The researchers' agree rate was therefore the higher of the two. On volume, the case study says Semgrep processes and analyzes thousands of security findings for customers daily. These headline figures are credited to Claude generally; the one Claude version the case study names is Claude 3.7 Sonnet.